A weekly run on Monday mornings is written as the cron expression `"0 9 * * 1"` in the Field monitor quickstart for Claude Managed Agents. The 9:00 start is read in Los Angeles time because the deployment sets its time zone to `America/Los_Angeles`. Both values, along with `type: cron`, belong to the `schedule` block of `deployment-weekly-field-digest.yaml`:

```yaml
name: Weekly field digest
schedule:
  type: cron
  expression: "0 9 * * 1"
  timezone: America/Los_Angeles
```